# Defending Agents Against Prompt Injection

Anthropic's guide "Zero Trust for AI Agents" devotes Phase 4 of its agent implementation workflow to prompt injection. Defenses must cover direct attacks, which arrive through user input, and indirect attacks, which arrive through external data sources. Three measures greatly reduce the risk, according to the guide.

**Input isolation.** Every natural-language input is treated as untrusted. Text typed by a user, uploaded documents and retrieved content all pass through validation before they can influence what the agent does. As evidence, the guide cites Microsoft's Spotlighting technique, which clearly delimits untrusted content and reduces the success of indirect injection attacks from over 50% to under 2%.

**Constitutional classifiers.** These are AI-based systems that scan prompts and responses for manipulation attempts, and they add a detection layer. The guide reports that Anthropic's approach blocked 95% of jailbreak attempts in testing, with minimal increase in over-refusal rates.

**A smaller attack surface.** Although this is a traditional security technique, the guide ranks it among the most effective ways to mitigate prompt injection. If only trusted personnel and resources can interact with the agentic system, a malicious actor's ability to hijack it is severely limited.

The habit of validating input carries into Phase 5, which secures tool access. There the guide applies validation to tool parameters just as it does to user input. Arguments to a tool call are checked before execution, on the agent side and on the tool side, and any parameter that exceeds expected ranges or contains suspicious content is rejected. High-risk tool invocations also pause for human review. The reviewer should be shown a clear description of the intended action, and approval decisions should be logged so that forensics can be performed later.